An individual account in the Claude Console is not enough to manage an IP allowlist with the Admin API. The beta IP allowlist endpoints work on an organization's list, using a credential for that organization, so the account holder first sets up an organization. After that, an Admin API credential such as an access token with the `org:admin` scope can read the list.